Lucía administers an internal HR-policy chatbot, and her manager asks how heavily it is used and why a few replies seem short. Her server has been keeping only the reply text and discarding everything else. The response that Google Cloud's Vertex AI sends back after Claude finishes generating contains three parts. Message is the generated text. Usage is the count of input and output tokens, the small chunks of text that Claude reads and writes. Stop reason says why the model stopped generating. Her server forwards the generated text to the client app, where it appears in the chat interface. By also recording usage and stop reason, Lucía can monitor how much the chatbot consumes and understand the model's behavior on the short replies.